**The progress report crashes when the agent has said nothing**

Tomás built a dashboard for a newsroom's fact-checking desk. When a research agent hits its spending limit, the dashboard shows the agent's latest remark, but sometimes it crashes on an empty list.

In Claude Managed Agents (beta), a session paused at `budget_reached` keeps an event log. Its `agent.tool_use` events are the tool calls made, and its `agent.message` events are what the agent said. An agent deep in research may have written no message when the cap fires, so the message must be optional. A Claude Cookbook run (default model `claude-sonnet-5-5`) paused with 11 tool calls and no message.

In the Python SDK (`anthropic>=0.121.0` for budgets):

```python
import anthropic

client = anthropic.Anthropic()
BETAS = ["managed-agents-2026-04-01"]

events = list(client.beta.sessions.events.list(session.id, limit=1000, betas=BETAS))
tool_calls = [ev for ev in events if ev.type == "agent.tool_use"]
messages = [ev for ev in events if ev.type == "agent.message"]
print(len(tool_calls))
if messages:
    print("".join(b.text for b in messages[-1].content if b.type == "text"))
```